**The spend by project or tag page**

The spend by project or tag page sits under **Organization settings** in claude.ai, at `https://claude.ai/admin-settings/usage/projects`. It shows Claude Enterprise usage and cost totals by project tag. A project tag is a label on a claude.ai project, made of a tag key such as `cost_code` and a value such as `CC-4410`. Group by your tag key to see the totals, which include tags on chats and sessions.